**Shortlisting a model for a biology lab's research assistant**

Scientists at a protein research institute want a helper that reads papers and talks through experimental results. The developer assigned to it is told to find the strongest Claude option for the subject and have a prototype running quickly.

Claude Mythos 5 belongs on the shortlist, because Anthropic describes it as the "most capable model for cybersecurity and biology research." The schedule has one dependency, though: verification is required. Only organizations verified through Anthropic's verification programs can use `claude-mythos-5`, and access is requested by applying to the program that covers the use case. The developer should put that application on the project plan before the prototype date. It is also worth looking at Claude Mythos 5.2, which is the current Mythos model.